**I've worked with a few template languages and they blur together. If I ask Claude for a Carbone template, what's to stop it from handing me Handlebars instead?**

Preventing that mix-up is a stated purpose of the Carbone Skill, the official Carbone reference plugin in the Claude marketplace. According to its listing, the skill "ensures Claude never invents or confuses Carbone syntax with other templating languages like Mustache or Handlebars." The wording names two problems: making up syntax that Carbone doesn't have, and borrowing syntax from a different language. This assurance is the listing's own claim. The skill documents Carbone's actual forms, such as data tags written `{d.path}` and complement tags written `{c.path}`.